`workflow_run_id` identifies a dynamic workflow run in Claude Managed Agents (beta), and its value starts with `wrun_`. Every thread created for a run carries that run's `workflow_run_id`, as does the `session.thread_created` event that announces the thread, which lets a client group a run's threads. For all other threads in the session, and for the `session.thread_created` events announcing them, `workflow_run_id` is `null`.